**Avoiding name collisions in third-party MCP extensions**

To keep a third-party Model Context Protocol (MCP) extension from colliding with someone else's name, take a domain that you own and reverse it, as Java packages do. A company that owns `example.com` ends up with `com.example/` and can call its extension `com.example/my-extension`. An identifier that begins with `io.modelcontextprotocol` carries the prefix that official MCP extensions use. This leading part of the extension identifier, before the slash, is the vendor prefix.